Owen operates a catalog of Model Context Protocol (MCP) servers for a university's research labs. He wants registry entries to carry a new field showing which servers offer workflow instructions for agents, and he plans to ask the group responsible for those instructions to approve the field.

That group cannot decide it. The Skills Over MCP Working Group defines how agent skills (rich, structured instructions for agent workflows) are discovered, distributed, and consumed through MCP, but registry schema decisions are out of its scope. Ownership of the schema belongs to the Registry WG (working group). The Skills Over MCP Working Group contributes requirements and coordinates with the Registry WG on skills discovery, distribution, and registry schema changes. Owen's need could inform those requirements, while the decision about the schema itself rests with the Registry WG.